"Search and Act — Zoom MCP Patterns" is a guide inside the zoom-mcp skill of the partner-built Zoom plugin, which lives in Anthropic's knowledge-work-plugins repository on GitHub. The file is `partner-built/zoom-plugin/skills/zoom-mcp/examples/search-and-act.md`. It collects patterns for finding meetings and then taking action on them with the current Zoom MCP (Model Context Protocol) tool surface, meaning the set of tools Zoom MCP exposes. Its patterns include searching by topic or time range, inspecting a meeting's assets, inspecting recording resources and creating a Zoom Doc.